# Porting Note: Calling Claude Tools from a Language with No Official SDK

Some teams work in a language for which Anthropic ships no official SDK. They can still use tool use, the Claude Messages API feature in which the caller describes functions and Claude asks for one to be run. The port comes down to reproducing one HTTP request, shown here in cURL:

```bash
curl https://api.anthropic.com/v1/messages \
  -H "Content-Type: application/json" \
  -H "x-api-key: $ANTHROPIC_API_KEY" \
  -H "anthropic-version: 2026-10-21" \
  -d '{
    "model": "claude-opus-5-6",
    "max_tokens": 16000,
    "tools": [{
      "name": "get_weather",
      "description": "Get current weather for a location",
      "input_schema": {
        "type": "object",
        "properties": {
          "location": {"type": "string", "description": "City name"}
        },
        "required": ["location"]
      }
    }],
    "messages": [{"role": "user", "content": "What is the weather in Paris?"}]
  }'
```

**Transport layer.** The URL is the ordinary Messages endpoint, and the request sets three headers: the content type, the API key and the version `2026-10-21`. None of the three mentions tools. The `tools` array in the JSON body is what enables the feature, just as `cache_control` in the body enables prompt caching.

**Serializer.** Each tool's `input_schema` has `"type": "object"`. Its parameters are entries of `properties`, and every entry carries a `type` and a `description`. Here the only parameter is `location`, a string described as "City name". A separate `required` array names the parameters that must be supplied.

**Deserializer.** The ported client has to recognize a `tool_use` block in the response, because that block tells the caller to run the tool and send a result back. Three fields need reading. The `name` says which tool is wanted (`get_weather`), the `input` object contains the arguments (`{"location": "Paris"}`), and the `id` labels this particular call (`toolu_abc123`).